**Q: I've used TypeScript for years and I'd expect a TypeScript verifier to look at `tsconfig.json` and types. Does the one in the Agent SDK Development Plugin do that?**

It does. The `agent-sdk-verifier-ts` agent checks the TypeScript configuration in `tsconfig.json`, and it checks type safety and imports. Those are two of eight areas that it covers in a TypeScript Claude Agent SDK application. The other six are SDK installation and version, correct SDK usage and patterns, agent initialization and configuration, environment and security (`.env`, API keys), error handling and functionality, and documentation completeness.